**We just upgraded, and I want to re-verify the Keycloak realm that our self-hosted Claude Managed Agents deployment uses. Agents are busy all day, though. Okay to run the tests alongside them?**

Wait until no agent works. The tests do need repeating after any upgrade, but every test change except the role removal can stop any agent. Those changes are the MCP server's URL in every scope's mapper, the **Custom audience mapping** value, and the claim name in the `jwt-claim-enforcer` executor.

If one of the tests fails, rerunning it alone isn't enough: fix that check and repeat every test. When you finish, delete the test agent's Keycloak user, since whoever can start that agent's sessions has every scope.